`allowed_hosts` is the narrower tool for an agent that installs packages while it runs in a `limited` Claude Managed Agents (beta) environment. Add only the registry hosts the agent needs, and leave `allow_package_managers` at `false`, since that setting would also open every repository and path on `github.com`, `gitlab.com`, and `bitbucket.org`. This advice is for installs during a run. Packages listed in the environment's `packages` setting are a different case and require `allow_package_managers` to be `true`.